**Escaping nested JSON schemas in shell scripts is painful. Does Claude Platform's `ant` CLI offer a cleaner way to request JSON outputs?**

It takes YAML. Pass a YAML body to `ant messages create`, for example through a `<<'YAML'` heredoc. The body holds `model`, `max_tokens` and `messages`, plus `output_config` with a nested `format` that contains `type: json_schema` and your `schema`:

```bash
ant messages create <<'YAML'
model: claude-opus-5-6
max_tokens: 1024
messages:
  - role: user
    content: John Smith wants to schedule a demo next Tuesday.
output_config:
  format:
    type: json_schema
    schema:
      type: object
      properties:
        name: {type: string}
        demo_requested: {type: boolean}
      required: [name, demo_requested]
      additionalProperties: false
YAML
```

JSON outputs are the structured outputs feature that sets the format of Claude's response. The JSON comes back in the response's text content block.